**`Read()` deny rules and Bash arguments: the 2.1.260 revert**

`Read()` deny rules were applied to Bash arguments in Claude Code 2.1.259, and Claude Code 2.1.260 (September 3, 2026) reverted that change. It had caused two problems. A deny rule like this one blocked `npm run build` in every mode:

```
Read(./**/build/**)
```

It also made `cd … && grep` commands raise a prompt, even in auto mode.